**How two conflicting rankings become one**

Suppose the semantic `VectorIndex` orders three chunks as Section 2, 7, 6 and the lexical `BM25Index` orders them as Section 6, 2, 7. With the constant k set to 1, Section 2 (ranks 1 and 2) earns 1.0/(1+1) + 1.0/(1+2) = 0.833 and finishes first. Section 6 (ranks 3 and 1) earns 1.0/(1+3) + 1.0/(1+1) = 0.75 for second place. Section 7 (ranks 2 and 3) comes third with 1.0/(1+2) + 1.0/(1+3) = 0.583. Claude Academy's "Claude with Amazon Bedrock" course uses these numbers to demonstrate Reciprocal Rank Fusion (RRF).